"We judge the captions by reading a few of them," says the owner of a furniture shop whose product descriptions come from the Claude API. Spending has climbed, and her first idea is to switch models.

Reading a few samples is not an eval, meaning a test that measures quality, so this app belongs on the no-eval checklist for cost optimization. Its levers go in this order:

1. Caching
2. Input trim
3. Agent-loop hygiene
4. Output
5. Batch
6. Effort
7. Model

Her first idea sits at the very end of that list. When nothing measures quality, a model swap is the riskiest change available, so the six other levers are tried before it. If the shop later builds a real eval, the order changes, and comparing models at different effort levels moves much earlier.